An organization's claude.ai connectors arrive in Claude Code self-hosted sessions by way of `api.anthropic.com`, provided connector delivery is enabled for that organization. An operator writing egress rules for runners and session containers in this public beta (Team and Enterprise plans) might expect a separate MCP host to be necessary. Self-hosted sessions never use it, so there is no reason to allow `mcp-proxy.anthropic.com`.